`url` and `file` are the two `Attachment.kind` values that a hillclimb eval report (claude-api skill, state schema v2) presents as a download/open chip. `file` covers docx, pptx and anything else. Like attachments of all other kinds, these two come with a Hide/Show toggle in `report.html`.

```json
[
  { "kind": "file", "ref": "inputs/slides.pptx" },
  { "kind": "url", "ref": "https://example.com/dataset" }
]
```